**Q: I'm new to connecting things to Claude, and I do a lot of candidate sourcing in Juicebox. A colleague told me I could start a Juicebox agent in Claude just from a job description. Is that right, or did she mix it up with something else?**

Your colleague has it right. The Juicebox listing in the Claude marketplace says you can "launch a Juicebox agent straight from a job description." According to that listing, connecting Juicebox to Claude lets you put Juicebox Agents to work finding candidates and also explore your sourcing insights. Launching agents is only part of what it describes: you can also ask Claude about your Juicebox usage, projects and outreach.